The workstation in Hana's lab runs a Claude Code version older than v2.1.265. She needs Claude Code to reach an internal company API whose connector, a Model Context Protocol (MCP) server, streams only over SSE (Server-Sent Events) and expects an API key in a header.

From v2.1.265 on, Claude Code switches from HTTP to SSE by itself when a server refuses HTTP. Hana's version doesn't, so she names the transport with `--transport sse` and adds the key with `--header`:

```bash
# Basic syntax
claude mcp add --transport sse <name> <url>

# With an authentication header
claude mcp add --transport sse private-api https://api.company.com/sse \
  --header "X-API-Key: your-key-here"
```

The same flag also serves anyone on a newer version who wants to connect over SSE directly. Because the SSE transport is deprecated, an HTTP server is the better choice where one is available.